Marta writes a nightly backup script that copies the text of every note an agent has saved on Amazon Bedrock. The store holds a few hundred documents, yet each listing she requests with the text included stops at 20 entries, and her first backup was incomplete.

That limit belongs to the `view` query parameter in the Claude API's memory operations. `view` decides whether each memory, a text document in a memory store, includes its `content`. When it is `full`, list operations return at most 20 items per page. List operations default to `basic`, which leaves `content` as `null`.

Marta's script therefore has to read every page when it lists with `view=full`. For a single document, she can call Retrieve a Memory, `GET /anthropic/v1/memory_stores/{memory_store_id}/memories/{memory_id}`, which defaults to `full`. Its documented example sends the beta header `anthropic-beta: managed-agents-2026-04-01`.